Qdrant Skills is a plugin made by Qdrant. It appears in the Claude plugin marketplace at claude.com/marketplace/plugins/qdrant-skills. What the plugin supplies is a set of agent skills for Qdrant vector search, and its listing names Qdrant as the maker. Those skills deal with subjects such as scaling, search quality, deployment and the use of Qdrant's SDKs.